`/context`, `/compact` and `/clear` combine into a practical check for a Claude Code session that has been running for a while. Begin with `/context` to find what takes up the most space in the context window, Claude's finite working memory. Next, run `/compact` to summarize the session if you are continuing the same feature, accepting that some details can be lost, or `/clear` to remove everything if you are starting something new. Finish by running `/context` again to see what changed.

Continuing the same feature:

```
/context
/compact
/context
```